**Question:** Our main service has Anthropic SDK tracing working nicely. The Managed Agents self-hosted sandbox, though, contributes zero tool spans. What did we miss?

**Answer:** Two things need checking. First, OpenTelemetry tracing has to be configured inside the process that runs the environment worker, since that worker (in the Python, TypeScript, and Go SDKs) emits the tool spans. Repeat the normal SDK setup there: install the latest SDK, register a tracer provider (the object that creates spans and hands them to an exporter), point an OTLP exporter at your observability platform, and configure the SDK options. Second, the sandbox needs a network path out. Permit traffic from it to your observability platform or to your OpenTelemetry Collector so the exported spans can arrive.